**Handle time balloons whenever an answer requires cross-checking three different help articles. Does that kind of lookup-heavy work suit Claude?**

It does. Anthropic's customer support agent guide calls this a need for quick information synthesis and lists it among the key indicators for automating portions of customer support with an LLM such as Claude.

The contrast it draws matches your situation. A human agent might need time to research a question or consult multiple sources before replying. Claude can quickly retrieve information from vast knowledge bases, process it and combine it. If customers are waiting while agents stitch together pieces from several articles, that delay is a sign Claude is worth applying to those conversations.